Because the competitive map made by Anthropic's asset-comps skill (anthropics/life-sciences repository) cites with inline links in both prose and table cells, those links aren't listed a second time at the end. The closing numbered list is reserved for reference-list citations and licensed records, and a map with neither simply omits it. When the list does appear, it follows Gaps under the heading Sources.